A teacher whose class mixes students working below, at and above grade level may need one lesson reworked for all three groups. In Claude for Teachers, that job belongs to an agent skill that adapts an existing math, ELA, science or social studies lesson to those three proficiency levels. Its name is `k12-lesson-differentiation`. Anthropic keeps its source code in the GitHub repository anthropics/k12-teacher-skills alongside three other skills: `k12-lesson-plan-creation`, `k12-lesson-prep` and `k12-check-for-understanding`.